A robotics club mentor, Devon, is helping students write a Windows bot that reads the frames and sound of their online meetings. The students found two ways to get at the data and are arguing over which one gives more.

Neither does, according to the Windows raw video capture guide in the Zoom plugin for Claude. The Zoom Meeting SDK has two methods for raw data, and both provide the same access: YUV420 video and PCM audio. They differ in the permission they rely on and in the consent dialog. Raw Recording relies on local recording permission and captures data with a "recording" consent dialog. Raw Streaming relies on live streaming permission and captures data with a "streaming" consent dialog. The students can settle the argument by working out which permission their bot can obtain and which of the two dialogs suits their meetings.